**Does Anthropic have to call into my server to hand it work? I don't have a public URL for the box that will run my Claude Managed Agents tools.**

No public URL is needed if you deploy the self-hosted worker in always-on mode. A worker is the process on your infrastructure that claims sessions and runs their tool calls. In always-on mode it is long-running and polls the queue continuously. All of its traffic is outbound HTTPS, so you expose no endpoint to Anthropic.

You can use either kind of stock worker for this: the `ant` CLI worker does always-on polling, and so do the SDK workers for Python, TypeScript, and Go. The other mode, webhook-triggered, is the one that needs an endpoint Anthropic can reach. Self-hosted workers are in beta on the Claude API and Claude Platform on AWS.